**New to the Anthropic Python SDK here. My prompt has Claude write its reasoning and then a category. How do I pull out just the label?**

The Claude Cookbook classification guide asks for `<response><scratchpad>...</scratchpad><category>Label</category>`, sets a stop sequence at the closing category tag, and splits the text:

```python
response = client.messages.create(
    messages=[{"role": "user", "content": prompt}],
    stop_sequences=["</category>"],
    max_tokens=4096,
    model="claude-haiku-5-5",
)
text = "".join(b.text for b in response.content if b.type == "text")
label = text.split("<category>")[-1].strip()
```

Here `client` is an `anthropic.Anthropic()` instance and `prompt` is your classification prompt. The `join` gathers only the text blocks of the response. Splitting on `<category>` and taking index `-1` keeps whatever follows the last such tag, which drops the scratchpad reasoning, and `strip()` removes surrounding whitespace.